An engineering manager at a travel startup is reviewing a plan to route the team's MCP (Model Context Protocol) server traffic through an Anthropic-assigned hostname. The plan assumes the code can be written once and left alone, because the team expects advance warning before anything it depends on changes.

That assumption does not hold for the feature involved, the Tunnels API in the Claude API. The Tunnels API, which creates MCP tunnels with `POST /v1/tunnels`, is in research preview and may change without a deprecation period. The manager should therefore schedule time to recheck the integration rather than count on a transition period between old and new behavior.

The plan also needs one concrete detail. Requests to the Tunnels API require this header:

```
anthropic-beta: mcp-tunnels-2026-06-22
```

Keeping the header value and the tunnel calls in one module gives the team a single place to edit.